**Q: I pass `sandbox` and inline `settings` in the TypeScript Agent SDK. How do those values get to the Claude Code process, and can I keep them off the command line?**

The `sandbox` option takes `SandboxSettings` and configures sandbox behavior programmatically. Both it and inline `settings` travel by the route that `settingsDelivery` selects. With the default, `'argv'`, they go to Claude Code as a command-line argument. With `'initialize'`, they are sent over stdin instead, which is the value you want.

```typescript
import { query } from "@anthropic-ai/claude-agent-sdk";

const result = query({
  prompt: "Analyze this code",
  options: {
    sandbox: mySandboxSettings,
    settingsDelivery: "initialize",
  },
});
```

Check your versions first: `settingsDelivery` requires Agent SDK v0.3.345 or later, and the `'initialize'` value additionally requires Claude Code v2.1.327 or later.